**Schema compilation failures in Claude structured outputs: 429 and 529**

Schema compilation is the step in which the Claude API compiles the JSON output schema of a structured outputs request. It can fail in two ways:

- **429 with error code `schema_compilation_rate_limit_exceeded`:** your organization used up its share of the time for compiling schemas. Retry later, or send fewer different schemas.
- **529:** this status can mean that the API can't compile your schema right now. Retry later.